After a surprising turn in discovery, a senior litigator at a bank wonders whether the rating he gave a case at intake is out of date. He wants something that makes him reconsider it without deciding for him.

The `matter-briefing` skill in the litigation-legal plugin of Anthropic's claude-for-legal repository includes a risk re-assessment check, described as "a prompt, not an answer." It puts three questions to counsel:

- Does `risk: [rating]` still feel right, or has the case moved?
- Does `materiality: [category]` still match? New facts might push toward reserve or disclosure.
- Does the matter need a new stakeholder? The skill's example is the CISO becoming relevant after a discovery development.

The check appears in the briefing produced by `/matter-briefing [slug]`, where the slug is the matter's short name. The litigator answers the questions himself. Changing a field is a job for `/matter-update`, since the briefing skill only reads.